**Key features of the Stripe plugin for Claude**

The Stripe plugin for Claude has three key features named in its marketplace listing. The first is error explanation, with code examples in the user's own programming language. The second is a set of test card references organized by scenario. The third is guidance on modern Stripe APIs such as CheckoutSessions, PaymentIntents and the Billing APIs.